**Hex for two secrets, base64 for the third**

Of the three values that `openssl` generates for the `.env` file of self-hosted Claude Managed Agents, two use `openssl rand -hex 32`: the database password and the server API key that applications send. The third is made with `openssl rand -base64 32`, and its job is to encrypt the secrets that the server stores. Anyone writing the file by hand should keep that difference in mind for the variable named `CMA_STORE__CREDENTIALS_ENCRYPTION_KEY`.